**Q: What does Claude Desktop do if the computer's ssh program won't launch? I haven't configured any SSH settings in the app.**

A: It switches to its own built-in SSH client. This fallback applies when the device can't start the OpenSSH client and two settings are in their default state: `sshTransport`, which chooses the client, is unset or `auto`, and `sshClientPath`, which pins a specific `ssh` program, is unset. Under those conditions the built-in client makes every connection for SSH remote sessions until Claude Desktop restarts. The switch isn't limited to the one host that you were trying to reach, so restart Claude Desktop after you repair OpenSSH on the device.